A list of levels that worked for one Claude model cannot be assumed to work for another, or for the same model under a different `thinking` setting. The level used when none is given can't be assumed either, because defaults differ between models. Both cautions concern effort, the Claude API setting for how many tokens the model spends. In practice, a sweep covers only the levels accepted with the `thinking` setting the code sends, and each request sets effort explicitly.